For Claude to coordinate an organization's projects across threads, files, and repositories in Claude Desktop on 3P, two managed-configuration keys have to be on. One is `projectsEnabled`, which allows projects at all. The other is the boolean `projectCoordinatorEnabled` ("Project coordinator", since 18.57950.1). Where `autoModeEnabled` is also in effect, Auto mode is normally what project chats and their threads run in, though a user can choose a different mode.